Shipping with Claude for Foundation Models, the beta Swift package that connects Apple's Foundation Models framework to Claude, calls for one of two setups. The first is App Attest, selected with the `.appAttest` value of the `auth:` parameter, which needs no back end. The second is a proxy on your own back end, selected with `.proxied`. If App Attest is the plan, review models and data retention before you settle on a model.